A self-hosted Managed Agents (beta) worker can be obtained from the SDK client as well as through an import of `EnvironmentWorker`. Both routes lead to the same class. In Python and TypeScript, the client route runs through the namespace that holds `environments.work.poller`, `environments.work.stats`, and `environments.work.stop`, where the factory is `client.beta.environments.work.worker(...)`.